**The nine-dogs example in the Claude Cookbook vision notebook**

The nine-dogs example appears in "Best practices for using vision with Claude" (Claude Cookbook, May 8, 2024), whose code sets the model to `claude-opus-5-5`. Asked only "How many dogs are in this picture?", Claude answered 10 for a photo of 9. It answered 9 after the text block next to the image was replaced with this one:

```python
{
    "type": "text",
    "text": "You have perfect vision and pay great attention to detail which makes you an expert at counting objects in images. How many dogs are in this picture? Before providing the answer in <answer> tags, think step by step in <thinking> tags and analyze every part of the image.",
}
```